**Q: What's the pitch for using Public Holdings in Claude? Do I have to learn special commands?**

According to its listing in the Claude marketplace, ordinary language is enough. Public Holdings is a connector that brings a Public investment portfolio into Claude, and the listing makes two claims about convenience: you avoid moving between apps, and you work through everyday prompts. Its exact words are: "Bypass the friction of switching apps, and execute your entire investing strategy with simple prompts in plain English." That sentence is the listing's own description of the benefit, covering both the app switching and the plain-English prompting.